**`textContent` versus `innerHTML` on eval pages**

`textContent` is the property used to put embedded data on screen in a custom eval or hillclimb page of the `claude-api` skill's tooling; `innerHTML` is never used for it. The rule applies when the page carries its data as JSON inside a `<script>` block. It comes with a companion rule for the build step, where each `<` in that JSON is written as `\u003c`.

```js
// in the page
cell.textContent = value;   // never cell.innerHTML = value
```